A session in Claude Managed Agents is a stateful resource, and its transcript persists until you delete it. Ending a session is therefore not what removes the transcript. Transcript persistence is separate from what the agent remembers: each new session starts with a fresh context by default, and carrying information into later sessions is the job of memory stores, a beta feature.